**Design note: mock data in the Claude Agent SDK workshop**

Every tool in anthropics/agent-sdk-workshop, the workshop repo for the Python Claude Agent SDK, is backed by static JSON stored in the repo. This mock data stands in for real business systems, and four rules govern it.

*One key is enough.* `ANTHROPIC_API_KEY` is the only external API key that the repo requires. There are no third-party keys and no network dependencies beyond the Claude API itself. The design removes the leading cause of derailed workshops, which is a room still setting up credentials for outside services.

*The names are invented.* Each company, person and service that appears in the mock data is fictional.

*The shapes are fixed.* A breakout is an exercise in which attendees assemble an agent from pre-built tools and sub-agents. Whoever adds one writes its mock data as JSON, and that JSON has to match the shapes described in `freeform/data/README.md`.

*The files are optional.* A tool category is a group of related tools that attendees can select. No category depends on its data files being present: when a file is missing, the tools return empty results gracefully instead of crashing. A maintainer who sees a tool come back empty should therefore check whether the data file exists, because its absence causes no crash.

In production, the mock implementations would be swapped for real integrations, and the `@tool` contract would stay the same.